**Quick start of the In-Meeting Apps guide**

The quick start in the Zoom plugin's In-Meeting Apps guide (Anthropic's `knowledge-work-plugins` repository) imports `zoomSdk` from `@zoom/appssdk` and configures it before anything else, passing three capabilities and version `'0.16'`. Next it reads the meeting ID from the `meetingID` field of the object that `getMeetingContext()` returns. Its final step is a call to `shareApp()`.

```javascript
import zoomSdk from '@zoom/appssdk';

await zoomSdk.config({
  capabilities: ['shareApp', 'getMeetingContext', 'getUserContext'],
  version: '0.16'
});

const context = await zoomSdk.getMeetingContext();
console.log('Meeting ID:', context.meetingID);

await zoomSdk.shareApp();
```